**Where Managed Agents reads `effort`**

Claude Managed Agents accepts `effort` in two places: on the model object of the agent, or in the model override of a session. The feature is always on, so an agent without a value still runs at a default level. For some models that default is not the one the Messages API uses. The location differs as well, since the Messages API takes the level as `output_config.effort` on each request, while Managed Agents attaches it to the model configuration.